The architecture of the email-agent demo in anthropics/claude-agent-sdk-demos has four layers. The code layer holds TypeScript listeners such as Finance Labeler, Newsletter Archiver and Priority Detector. The SDK layer contains ListenersManager and ListenerContext. The AI layer consists of Claude subagents, and the email layer has the IMAP Manager and a database. ListenerContext sends `callAgent()` to the subagents, which return structured output. It sends `addLabel()` and archive operations to the IMAP Manager, and `updateEmailFlags()` to the database.